An existing Anthropic commitment can be put toward an AI assistant for financial advisors, provided the organization already holds such a commitment. The purchase channel is the Claude Marketplace, where the product is available. The assistant in question is Zocks, which is powered by Claude and built for financial services firms.